# Configuration review: a third-party rollout of Claude Desktop v4.16336.0

An administrator proposed these changes for a third-party (3P) deployment that mixes v4.16336.0 (2026-11-03) with older versions:

```text
deploymentMode                        3p (served from the bootstrap server)
sessionStatusLine                     adds platformOverrides
inferenceGatewayAutoModeServerChecks  on
disabledBuiltinTools                  unchanged
coworkEgressAllowedHosts              unset
```

**`deploymentMode`: change required.** This key, added in that release, is not read from a bootstrap server. Put it in the profile together with your provider or `bootstrapUrl`, because `3p` without one of them opens Claude.ai's sign-in. Older versions read only `disableDeploymentModeChooser`, which Setup no longer offers, so set that to `true` as well.

**`platformOverrides`: postpone.** It runs a different status line program on Windows, macOS or Linux. An older version that finds it rejects all of `sessionStatusLine` and shows no status line. Add it after every device has updated.

**`inferenceGatewayAutoModeServerChecks`: confirm intent.** The setting is temporary and off by default. Turning it on has the provider behind the gateway check risky Auto mode actions, and that provider receives session details such as folder paths and a user name.

**`disabledBuiltinTools`: decide.** The release gave Code sessions with Bash a Monitor tool, where each new batch of output from a watched command starts a turn with nobody typing. Add `Monitor` to this list if that is unwanted.

**`coworkEgressAllowedHosts`: check devices configured only by a local file.** On those devices, even when a script copied the file, Code tab shell commands can reach the network while this key is unset and `blockReadsOutsideWorkingDirectories` is off. An empty list still blocks them where Claude Code's sandbox runs.